**Code Review: note under the still-open findings list**

Code Review follow-up reviews gained an explanatory note, as reported in the Claude Code 2.1.268 release notes (September 10, 2026). The note was placed under the list of still-open findings. It said that resolving a finding's thread, not just replying to it, stops later reviews from counting that finding as open.